**I'm new to this space. Beyond meeting notes, what did tl;dv's CEO think AI could eventually do for companies?**

Raphael Allstadt, co-founder and CEO of the meeting intelligence company tl;dv, envisioned AI changing how organizations onboard people and transfer knowledge. He offered two examples in Anthropic's case study on tl;dv. Someone joining a new company could get up to speed on everything they need to know from a few summaries. Someone taking over a customer account could instantly understand its full context, as if they had served that customer for years. Allstadt framed this as a goal still in progress: "That's the future we're building with Anthropic."